`period_to_date_spend` and `amount` are the two inputs for measuring how much of a cap a Claude Enterprise member has consumed. The Spend Limits API does not filter on this ratio server-side, so the calculation belongs in the calling code. Divide the first value by the second for members whose cap is positive, then flag results at or above a chosen threshold. A `"0"` cap counts as already at-limit, and a null cap is unlimited. This Python SDK example uses 80 percent:

```python
from decimal import Decimal

import anthropic

client = anthropic.Anthropic()

effective_limits = client.beta.organization.spend_limits.effective.list(
    user_ids=["user_01AbCdEfGh", "user_01JkLmNoPq"], limit=100
)

for effective_limit in effective_limits:
    scope = effective_limit.scope
    if scope.type == "user" and effective_limit.amount is not None:
        cap = Decimal(effective_limit.amount)
        spent = Decimal(effective_limit.period_to_date_spend)
        if cap == 0 or spent / cap >= Decimal("0.8"):
            print(f"flag {scope.user_id}")
```